Before TypeScript or JavaScript code can send anything to the Claude API through AWS Bedrock, it needs a client object. With AWS credentials set up so that the AWS Node SDK can find them, two statements produce one:

```js
import { AnthropicBedrock } from '@anthropic-ai/bedrock-sdk';

const client = new AnthropicBedrock();
```

The first statement pulls a class out of the `@anthropic-ai/bedrock-sdk` package, and the second creates an instance of it. That class, the client of the Anthropic SDK for AWS Bedrock, is named `AnthropicBedrock`.